A research editor notices that a draft note quotes a chief executive on guidance that sounds a year out of date. The likely cause is one that the earnings-analysis skill in Anthropic's financial-services repository calls a common mistake: grabbing an old earnings call transcript without checking its date.

The skill, part of the earnings-reviewer plugin, tells Claude to verify the date printed on the transcript itself before using any transcript. That date must match the earnings release date, within ±1 day. The workflow gives an example: if the transcript says "Q2 2023" but the release was "Q3 2024", the wrong transcript was obtained. The editor can apply the same test by putting the two dates side by side.